**Why Claude may say it doesn't know whether a tool ran**

A user who sends a file to a connector can hear from Claude that it doesn't know whether the tool ran. Claude can say this when 60 seconds pass without the MCP server's response reaching it on the second call of the upload. Servers built on the experimental MCP extension `io.modelcontextprotocol/files` should finish their file checks and tool execution with time to spare under that 60-second mark.